**Loopback hosts in a Claude Desktop bootstrap response**

Loopback hosts, meaning `127.0.0.1`, `localhost` and `[::1]`, are ignored by Claude Desktop when they appear in a bootstrap response. That response is the JSON configuration an organization's bootstrap server returns for a user. The rule covers any key whose value is a URL, and the scheme makes no difference: `https://localhost` is ignored just as `http://localhost` is.